`plugin_installation_setting` objects have no `id` and no actor. In the Claude Enterprise Plugins API each one is addressed by `(plugin_id, target)`:

```json
{
  "type": "plugin_installation_setting",
  "plugin_id": "plugin_01Hq3vX8kZcN2mB7pR4tY9wL",
  "target": { "type": "rbac_group", "rbac_group_id": "rbac_group_01F3xQqQzXyWvUtSrQpOnMlK" },
  "installation_preference": "available",
  "created_at": "2026-09-02T10:00:00Z",
  "updated_at": "2026-09-02T10:00:00Z"
}
```

The person or key behind a change appears on the `plugin_installation_preference_updated` event in the Activity Feed. Changing a setting does not alter the `updated_at` of the plugin itself.